A used-equipment marketplace receives several photos per listing: the machine, its nameplate, and its hour meter. The developer's app pulls model and serial details from them using an older Claude model, sending photos one at a time because combined results were unreliable.

Claude Opus 4.5 and Claude Opus 4.6 are worth trying here. Both have improved vision capabilities compared with previous Claude models and perform better on image processing and data extraction. The gain is particularly clear when multiple images are present in context, so the developer can test supplying a listing's photos together.

These improvements carry over to computer use, where Claude works with an on-screen interface. Claude Opus 4.5 and Claude Opus 4.6 interpret screenshots and UI elements more reliably, which matters if the marketplace later wants an agent to enter the extracted details into a dealer's web form.